Dust lets a customer choose the model behind any of its AI agents from a dropdown menu, and switching requires no code changes. Beneath the interface, every model, Claude included, receives its own prompting and context strategy, so more capable models do not add complexity for users. Describing its comparisons between models, Dust said: "Claude consistently stood out on the criteria that matter most: instruction-following, nuanced writing, and reliable tool use." Anthropic's case study does not name the Claude versions compared.